An HTTP-based Model Context Protocol (MCP) server can log to standard output without harm. Text written to stdout doesn't interfere with HTTP responses, so this kind of logging is fine. A STDIO-based MCP server is the opposite case: there, writing to stdout corrupts the JSON-RPC messages and breaks the server, which is why a Rust STDIO server avoids `println!()` and `print!()`.